A few days after his company moved Claude Desktop from its cloud provider to Claude Enterprise, Tomasz, a logistics planner, noticed that his weekly shipment summary now ran in the cloud. He had never clicked anything to agree to that, so he filed a help-desk ticket assuming something had gone wrong.

Nothing is broken. When a user can run tasks in the cloud, for example because **Chat and Cowork unified** is on, Claude Desktop can move their scheduled tasks in the Claude tab that are on to the Claude Enterprise organization's cloud. That move happens in the background. The user isn't asked first and sees the change in the app only afterward, so the help desk can tell Tomasz that no prompt was missed. Organizations with the HIPAA configuration applied are the exception, because Claude Desktop moves no tasks there.